Dotless hostnames, such as `proxy`, stop resolving when self-hosted Claude Managed Agents on Docker Compose is upgraded from 0.17.0 or earlier. What to do depends on where the name appears. In an `issuer_url`, a vault credential, or a URL that an existing session uses, keep the name, since tokens and credentials depend on it. Map it to its address under `extra_hosts` for `cma-server` in `docker-compose.yml`, and repeat that for any `cma-egress` service. Replace every other dotless name for an outside host with the fully qualified name.